**When a request is blocked and the app has no plan B**

Some requests in Kenji's writing-assistant app, which runs on Claude Fable 5, are stopped by a safety classifier. His users see a generic error, and his only workaround is asking them to try again.

The Claude Cookbook recipe "Classifier fallback and billing for Claude Fable 5", published in June 2026, addresses this. It shows how to detect a safety classifier block on Claude Fable 5 and then fall back to Opus 4.8. Two routes are covered: server-side fallback and SDK-based client-side fallback, where the SDK in the application handles the switch. Because Kenji's app streams text as it is generated, the recipe's coverage of streaming behavior matters to him. It also explained the billing changes that were new in June 2026, which he should read before choosing a route.